**Advisor threads in Claude Managed Agents: what the client can see**

An advisor in Claude Managed Agents (beta, header `managed-agents-2026-04-01`) is a model that a session's primary thread consults mid-turn for strategic guidance. Every consultation runs in a thread that the platform spawns under the reserved name `anthropic.advisor`, and the advice reaches the primary thread as an `agent.thread_message_received` event.

How much of that advice your client can read depends on the advisor model's policy. The behavior mirrors the result variants of the advisor tool on the Messages API. A model that returns plaintext results there delivers readable text content in Managed Agents. A model that returns redacted results there delivers this placeholder as the message content, on every client surface:

```json
[{"type": "redacted"}]
```

Redaction affects only the client's view. The agent itself still reads the complete advice server-side. Claude Opus 5.6 (`claude-opus-5-6`) is a redacted advisor, while `claude-opus-4-8` is a plaintext one, valid only when the agent's own model is `claude-opus-4-8` or below.

The advisor's thinking is a separate matter: it is never surfaced to the client, with plaintext and redacted advisors alike.

The `redacted` block travels in one direction only. A client cannot send one into a session, and an event that contains such a block is rejected with a 400.

Consultations remain visible as threads even when their content is hidden. In the session's thread list, an advisor thread has `agent` set to `{"type": "advisor", "model": ...}`, where the model is the one you configured, and its `parent_thread_id` points to the primary thread.